"AI agents find signals, enrich leads, enable outreach" is the tagline that the Claude marketplace on claude.com shows for lemlist. The line names three activities: finding signals, enriching leads and enabling outreach. Visitors to that marketplace page also see an option labelled "Add to Claude", next to the lemlist name and the tagline.